**`single_use_link` and `create_shares` in the Zoom Scheduler API**

`single_use_link` and `create_shares` are operation IDs for two POST operations in the Zoom Scheduler API, as listed in the Scheduler reference of the Zoom plugin for Claude. The first is the single use link operation under the scheduling links tag. The second creates shares and belongs to the shares tag.

```
POST /scheduler/schedules/single_use_link   single_use_link
POST /scheduler/shares                      create_shares
```